**Strange result: I moved one step in my Claude model × effort search and cost jumped. Should I write that configuration off as expensive?**

Check the prompt cache before you do. A model or effort change can silently turn a healthy cache into a cost regression that looks like model behavior. The cache is per-model, and on the Messages API a mid-conversation change of the top-level effort can invalidate all or part of it.

For the suspicious run, confirm that cache breakpoints are set, the cached prefix has no dynamic content, and `cache_read_input_tokens` is nonzero. If reads dropped, find the specific invalidator and measure again. Going forward, re-verify cache health after every step of the model × effort search, since the check you did at setup doesn't cover later changes.